Sam, a freelance developer, has two Model Context Protocol (MCP) projects on his desk. One is a helper he is still building on his own computer. The other is a server a customer expects to grow to many users. Out of habit he was about to wire both the same way.

MCP offers more than one transport, the method that carries messages between client and server, and the choice should rest on three criteria: deployment requirements, functionality needs, and scaling constraints. STDIO uses standard input/output streams and serves local development, which matches the helper. StreamableHTTP works over HTTP and is the one to evaluate for the customer's server, with the warning that scalability there can mean sacrificing features. Claude Academy's course "Model Context Protocol: Advanced topics" teaches how to choose a transport on these criteria.